**I just inherited our Claude API integration, and it creates a user profile for every end customer. What else can I do with those profiles, and will any of our credentials work?**

Once a Claude Platform user profile exists, you can manage it in three ways. You can check whether Anthropic has restricted or banned it, update it when the end customer's details change, and delete it when the customer leaves or asks you to erase their data.

As for credentials, they have to belong to the organization that created the user profile, and you should use the same ones the profile was created with. You also need the profile's ID, which starts with `uprof_`. Look for wherever your predecessor's code stored that ID when it created each profile.